**Worked example: picking Zoom Team Chat endpoints for files, messages and emoji**

Suppose an integration must share a design file in Zoom Team Chat, post a note about it, react to a reply, and add a custom emoji. The endpoints below come from team-chat.md, the Team Chat endpoint inventory in the Zoom plugin of anthropics/knowledge-work-plugins. Each path is relative to `https://api.zoom.us/v2`.

*The file.* The Chat Files tag has four operations, two of them POSTs. Sending a chat file is POST `/chat/users/{userId}/messages/files` (`sendChatFile`). Uploading a chat file is POST `/chat/users/{userId}/files` (`uploadAChatFile`). The other two work on `/chat/files/{fileId}`: GET returns file info (`getFileInfo`) and DELETE removes the file (`deleteChatFile`).

*The note.* POST `/chat/users/{userId}/messages` sends the chat message (`sendaChatMessage`). To see the user's messages, the integration calls GET on that path (`getChatMessages`).

*The reply.* GET `/chat/users/{userId}/messages/{messageId}/thread` retrieves a thread (`retrieveThread`). Reacting uses PATCH on `/emoji_reactions` beneath the same message path (`reactMessage`), and PATCH on `/status` marks the message read or unread (`markMessage`).

*The emoji.* Custom emojis belong to a separate tag, Chat Emoji, with three operations. GET `/chat/emoji` shows the existing custom emojis (`listCustomEmojis`), POST `/chat/emoji/files` adds one (`addACustomEmoji`), and DELETE `/chat/emoji/{fileId}` removes one (`DeleteCustomEmoji`).

Scope names are defined per operation and are frequently granular, so the inventory advises checking each operation's Zoom API Hub page for the exact scopes before implementation.